A slow tide-table lookup is the one tool a sailing-route planner runs on its own servers. Occasionally, sending back the lookup's result raises an exception, and the whole listener dies while other legs of the route are still being worked on.

The planner uses Claude Managed Agents (beta) with dynamic workflows, where a workflow run does its work on threads the server creates and archives. The server can refuse an answer to a custom tool call with a 400, for instance one that comes after it archived the call's thread. The loop that follows runs should log the refusal and go on. In the Python SDK, with `event` as the `agent.custom_tool_use` event and `result` as the tool's text output:

```python
try:
    client.beta.sessions.events.send(
        session.id,
        events=[{
            "type": "user.custom_tool_result",
            "custom_tool_use_id": event.id,
            "content": [{"type": "text", "text": result}],
        }],
    )
except anthropic.BadRequestError as error:
    print(f"Answer to {event.name} refused: {error.message}")
```

The loop then keeps reading until an `end_turn` idle with no run open, or until the session terminates.